**Q: I figured the company profile questions in the corporate-legal setup only show up if I turn on certain modules. Am I wrong?**

You are. Part 1 of the corporate-legal plugin's cold-start interview (anthropics/claude-for-legal), the 2-minute company profile, always runs, whichever practice-area modules are active. It opens by asking whether you have a delegation-of-authority policy, a board-approved authority matrix or a prior corporate-governance memo to share. If you provide one, the skill tells Claude to read it, extract company identity, legal-team size and escalation/authority structure, confirm what it found with you, and skip the corresponding detailed questions. That is the way to shorten Part 1.